**Should every Claude agent use tool search?**

*A colleague says it always saves tokens, so I was going to add it to my small agent with four short tool definitions.*

"Always" is wrong, and your agent is probably the exception. Tool search, used with `defer_loading`, lets Claude look up tool definitions as needed so the full set of schemas isn't loaded up front. It's the lever to reach for when many tools, or heavy schemas, are what drive your Claude API cost. Below roughly 10K tokens of schema, though, the search step is overhead. Add up the tokens in your four definitions: if the total falls under that mark, skip tool search and look for savings wherever your token profile shows the money going.